The skill clarity-click-heatmaps belongs to the Microsoft Clarity Skills plugin that Automations.app lists in the Claude marketplace. It interprets two kinds of data from Microsoft Clarity: aggregate click heatmaps and element-level click distributions. The skill does this without confusing clicks with users and without confusing clicks with conversions.